**We deployed our Claude Enterprise MCP tunnel with Helm and didn't supply our own server certificate. Where does the CA certificate live, and how do I get its fingerprint?**

The certificate authority (CA) certificate sits base64-encoded under the `ca.crt` key of the Kubernetes secret `mcp-tunnel`, in the `mcp-tunnel` namespace. This command extracts it, decodes it and prints the SHA-256 fingerprint:

```bash
kubectl -n mcp-tunnel get secret mcp-tunnel -o jsonpath='{.data.ca\.crt}' | base64 -d |
  openssl x509 -noout -fingerprint -sha256 | cut -d= -f2 | tr -d : | tr A-F a-f
```

If your install has another name, use it in place of `mcp-tunnel`. Compare the 64 hexadecimal characters with **Certificates** on the tunnel's page. On a release before 3.0.0, ask your Anthropic account team for the fingerprint instead.